**`technician_step` in the claude-for-manufacturing downtime record**

`technician_step` is a required enum in the claude-for-manufacturing plugin's downtime record that tracks Chain 4's pause for the technician. `confirmed` means the technician came back and confirmed or corrected the cause. `pending` means the chain paused and is waiting. `skipped` means no technician step happened, as with a test, a demo, or a record folded in straight away. The field says why a diagnosis is still advice, and both the report and the dashboard state which case applies.

```yaml
technician_step: pending
```